**My file has the CA cert and its private key together. Can I just drop the whole thing into the MCP tunnel's Add certificate window?**

Take the key out first. The **Add certificate** modal window in the Claude Console rejects private-key material, along with any content that isn't a `BEGIN CERTIFICATE` block. Give it only the CA certificate, in one of three ways: click **Choose file** and select a `.pem`, `.crt`, or `.cer` file, drag the file onto the text area, or paste the PEM block directly. The file must be 8 kB or smaller. You reach the window from the **Certificates** section of the tunnel's detail page. MCP tunnels on Claude Platform are currently in research preview.